The pre-delivery QA (quality assurance) checklist in the validate-data skill of Anthropic's Data Analyst plugin opens with six data quality checks. Source verification confirms which tables or data sources were used and whether they suit the question. Freshness requires that data be current enough and the "as of" date be noted. Completeness means no unexpected gaps in time series or missing segments. Null handling, deduplication and filter verification are the other three.